The request went through, yet the developer of a Java bedtime-story generator has a `Message` object in hand and no obvious string to show on the console. In the Anthropic Java SDK, a Claude API response carries a list of content blocks, returned by `response.content()`, and the words are inside the text blocks. To print them, stream the blocks and keep only the text ones:

```java
import com.anthropic.models.messages.Message;

Message response = client.messages().create(params);
response.content().stream()
    .flatMap(block -> block.text().stream())
    .forEach(textBlock -> System.out.println(textBlock.text()));
```

Here `client` is an `AnthropicClient` and `params` is a built `MessageCreateParams`. The name `text()` appears twice: `block.text().stream()` inside `flatMap` lets only text blocks through, and `textBlock.text()` returns the text that gets printed.